**In MCP Events, is permission checked once when I subscribe? And once my agent gets an event, is it cleared to act on it?**

No on both counts. A server implementing the MCP Events extension (`io.modelcontextprotocol/events`, Beta) authorizes at every step. At subscribe time it verifies that the principal, meaning the identity making the request, may subscribe with the given arguments. It checks permission again at delivery time, and if access has been revoked it terminates the subscription.

Getting an event grants nothing either. An agent told about a production incident isn't thereby authorized to do anything about it: each follow-up tool call it makes goes through normal MCP authorization.